Saving a file to OneDrive or SharePoint from Claude Desktop on 3P works for files of 10 MB or less, starting with version 20.10192.0. Two kinds of `managedMcpServers` entry can carry the file: the Anthropic-hosted remote Microsoft 365 connector, or the organization's own server offering Anthropic's `sharepoint_upload_file` or `sharepoint_update_file` tool. The key that permits it is `mcpFileUploadsEnabled`, off by default; if an administrator had turned it on before, updating a device is all it takes for Claude to begin. Code sessions on an SSH host can't use the key, nor can a HIPAA-ready organization on the Enterprise Admin Console.